**Worked example: an on-call shift with the incident.io connector for Claude**

Consider an engineer who has added the incident.io connector to Claude and receives a page during a shift. According to the connector's Claude marketplace listing, four response tasks are available to her: acknowledging (or "acking") pages, checking who is on call, declaring and triaging incidents, and tracking follow-ups.

1. **Acknowledging the page.** She asks Claude to ack it. The connector's listing names six tools in the escalation family: `escalation_list`, `escalation_show`, `escalation_respond`, `escalation_stats`, `escalation_path_list` and `escalation_path_show`.
2. **Checking who else is on call.** Before going further, she asks who is on call so that she knows which colleagues to involve.
3. **Declaring and triaging.** She judges the problem serious enough to declare an incident, then works through triage.
4. **Recording follow-ups.** Once the problem is under control, she notes the remaining work. Four listed tools carry the follow-up prefix: `follow_up_create`, `follow_up_list`, `follow_up_stats` and `follow_up_update`.

If she needs to consult her team's incident.io catalog at any point in the shift, the listing names three catalog tools. Two concern entries, `catalog_entry_list` and `catalog_entry_show`, and one concerns types, `catalog_type_list`.

The steps above match tasks to tool families by name. The listing gives the capabilities and the tool names, and the order of steps here is only one plausible sequence.